**"Template-Based Generation" pattern**

"Template-Based Generation" is a pattern for Claude Code plugin commands shown in the plugin-dev command-development skill of Anthropic's claude-plugins-official repository. The command uses two `@` file references, one to a template bundled with the plugin and one to the user's file passed as the first argument, `$1`. It then asks for output that follows the template, which yields a standardized format. The example, `commands/gen-api-docs.md`, applies it to API documentation:

```markdown
Template structure: @${CLAUDE_PLUGIN_ROOT}/templates/api-documentation.md

API implementation: @$1

Generate complete API documentation following the template format above.
```